**Q: What can I actually ask for on an Asana task? I want due dates, which section it sits in and a link, but I don't know the field names.**

Request them through `opt_fields`, the Asana REST API parameter that expands a record. The asana-api skill's endpoint reference in anthropics/claude-tag-plugins lists these key task fields: `name`, `notes`, `html_notes`, `completed`, `completed_at`, `assignee`, `assignee_status`, `due_on`, `due_at`, `start_on`, `projects`, `memberships`, `parent`, `num_subtasks`, `tags`, `custom_fields`, `dependencies`, `dependents`, `followers`, `permalink_url`, `created_at` and `modified_at`. For your case, `memberships` gives the project plus the section, so this selection fits:

```
opt_fields=name,due_on,due_at,memberships,permalink_url
```